A developer may find that a Claude Opus 5.5 SWE-bench Pro score in Anthropic's cost and intelligence comparisons differs from the one in the model's system card. The two numbers measure different things. The system card reports runs at `max` effort over another set of problems. The cost comparisons rely on 482 problems picked to work with Anthropic's evaluation harness, a selection that also makes the scores not comparable to the public leaderboard. That 482-problem selection is Anthropic's SWE-bench Pro subset.